**`/radio` in Claude Code**

`/radio` is a Claude Code command that opens Claude FM, a lo-fi radio stream, in your browser. It has a fallback for environments without one: when no browser is available, the command prints the stream URL instead of opening a page. You run it inside a session by typing `/radio` at the start of a message.